**Scheduled deployment runs and custom tools in the Research Desk workshop**

Scheduled deployment runs in Anthropic's Research Desk workshop (anthropics/cwc-workshops, built on Claude Managed Agents) have no orchestrator. The orchestrator is the app's server-side watcher that answers custom tool calls, such as the head of research's `dispatch_analysts` tool, which fans out one filing analyst per ticker. With nothing answering those calls on a scheduled run, the weekly memo agent does not dispatch analysts. It works directly from the desk's memory store and from EDGAR, the SEC's filing system.